A local Claude Code session offers lower latency than a cloud session, which makes it the one to use for tasks that require immediate feedback and rapid iteration. Local here means Claude Desktop, your terminal, or your IDE, as opposed to cloud infrastructure. You can watch Claude work in real time, and if something goes wrong early in the process, you can stop it or redirect it.